Giving a single Claude Code subagent extra MCP servers, or lifecycle hooks scoped to it, is done in the subagent file's frontmatter. For servers, use `mcpServers`: refer to an already-configured server by name, like `"slack"`, or define one inline with the server name as key and a full MCP server config as value. These join whatever servers the subagent inherits. For subagent-scoped lifecycle hooks, use `hooks`. Neither field takes effect when the subagent comes from a plugin; copying the agent file into `.claude/agents/` or `~/.claude/agents/` is the way to get them.